Two healthcare services companies that both handle prior-auth manually could share one implementation across two deployments. A company with working invoice processing can have fast followers among its peers, and three portfolio companies buying the same tool have a pricing conversation with the vendor. These illustrate the three kinds of "replay", one successful play run at several companies, each listed with a lead company that proves it and followers that copy it. Anthropic's `ai-readiness` skill in the anthropics/financial-services repository calls this the highest-leverage move in a portfolio.